**How to find and lift a WAF block on a Claude MCP connector**

"Couldn't reach the MCP server" is the error Claude shows when it can't complete the connection handshake with a connector's MCP server. The wording suggests a network failure, but that isn't always the cause. A hostname that resolves to a private IP comes first in the order of causes. If DNS is correct, the next suspect is a layer in front of your application: a CDN, a web application firewall (WAF), a bot-management rule or a rate limiter. Any of these can stop Claude's request before your code sees it.

1. **Trigger the failure.** Attempt to connect the server in Claude, on claude.ai or in the desktop app, and note the time.
2. **Open the edge or CDN logs.** Application logs won't help, because a blocked request never arrives there.
3. **Search for `403` and `429` responses** that your application didn't produce, paying most attention to the time of the Connect attempt.
4. **Remove the block in one of two ways.** You can allowlist Anthropic's published outbound IP range in the WAF or CDN configuration, taking the current range from the IP address reference page. Alternatively, you can exempt your MCP and OAuth paths from the rule that is blocking them.
5. **Connect again** and watch the edge logs for further `403` or `429` responses.

If the error persists and no other documented cause fits, run the diagnostic checklist for connectors. When that turns up nothing, report the problem to Anthropic and include the error's reference ID.